**Access bundles** is the Claude Tag Configure page setting where a channel manager (an Enterprise plan member who sets up an assigned Slack channel without the Owner role) handles credentials and plugins. The manager can add, rotate, test and remove credentials and turn plugins on or off, both in the bundle Claude created for the channel and in any bundle the manager created for it. If the channel has no bundle yet, the manager can create one. Bundles created by an Owner or a Claude Tag admin, and bundles that other channels share, can't be edited by the manager.